An engineer rebuilds the sandbox image from scratch, and afterwards the agent, blocked from a host, never asks for access.

One cause found in the openshell-policy reference (anthropics/claude-quickstarts) fits. On NVIDIA OpenShell 0.1.2's docker driver, each sandbox has separate workload and supervisor containers, and the supervisor installs the policy advisor guide into its own root filesystem rather than the workload's:

```
/etc/openshell/skills/policy_advisor.md
```

In the reference's run, without that guide the agent found `policy.local` but would not guess its API.

The reference's sandbox image therefore carries 0.1.2's guide itself, in `sandbox/openshell-skills/`. An engineer building a custom image should include it too. Because the copy matches version 0.1.2, the architecture document says to update it along with OpenShell.